Each time a pet owner opens a chat, a veterinary clinic's booking assistant is handed the address of the appointment tool together with a pasted token. The developer wants the assistant to obtain its own token instead.

Self-hosted Claude Managed Agents covers this with workload authorization grants, which are in beta. The server signs a short-lived JWT that identifies the agent and trades it for an OAuth access token at the authorization server that protects the MCP server.

The developer's first step is to move the declaration. The MCP server is declared on the agent, not on the session, and the declaration carries its toolset and its exact URL. It has no `auth` field. If the clinic also runs a reminder agent that calls the same MCP server, the developer repeats the setup for that agent, because it is done once per agent.